**Partly finished changes after a Claude API 403**

Archiving a service account can end with the account archived while some of its API keys remain unarchived. Removing a user can end with the person still a member, possibly signed out and with some of their keys turned off. Updating an API key, by contrast, leaves the key exactly as it was. These are the outcomes of the Claude API error `api_key_requester_unconfirmed`, returned with HTTP status 403, and repeating the request is safe.